Aisha's team keeps its coding conventions in a CLAUDE.md file in the repository. Her Python automation script narrowed the settings it loads to `["user"]`, and since then she has been pasting the conventions into every prompt by hand because the agent stopped following them.

In the Python Agent SDK, loading CLAUDE.md project instructions goes through the `setting_sources` option of `ClaudeAgentOptions`, the list that selects which filesystem configuration sources are read. To load those instructions, she includes `"project"` in the list:

```python
from claude_agent_sdk import ClaudeAgentOptions

options = ClaudeAgentOptions(setting_sources=["user", "project"])
```

The `"project"` value is also the one that loads the shared, version-controlled settings in `.claude/settings.json`, so adding it brings in that file too. With `"project"` listed, Aisha can drop the pasted conventions from her prompts.